A live, at-a-glance widget "instead of a wall of text" is what one Claude marketplace listing promises to people who ask Claude about weather and related conditions. The same listing claims real-time data in every widget and coverage of whatever location the user names, and it credits Tomorrow.io's global weather intelligence platform as the power behind them. The plugin described this way is the Tomorrow.io Weather MCP App.